A graduate student leaves Claude Code repeating a coding task on his analysis scripts and returns to find it still going, even though a message earlier in the session said in plain words that the work was finished. He wants to know what the loop was waiting for.

In the Ralph Loop plugin from anthropics/claude-plugins-official, completion is signalled by Claude outputting a `<promise>` tag, for example:

```
<promise>TASK COMPLETE</promise>
```

The stop hook, which intercepts each exit attempt and feeds the same prompt back, looks for this specific tag. Without the tag or a `--max-iterations` limit, the Ralph loop runs infinitely. The student can set the phrase with `--completion-promise <text>`, ask in the prompt for it to be output in the tag, and add `--max-iterations <n>` as a cap.